Some credits on a Claude account were never bought, so there is no payment to return for them. The monthly API credits that Claude Max, Ultra, and Team plans include fall in this category and are not refundable. Whatever is left of them lasts only until the billing cycle closes, since that is when they expire.